# Reference table: what each client event reaches during a workflow run

In a Claude Managed Agents (beta) session, the agent works on the primary thread. With dynamic workflows it can also start runs, and each run has threads of its own. The table lists what a client can send while a run is open, and what each one affects.

| You send | Effect | Ends a run? |
|---|---|---|
| `user.interrupt` without `session_thread_id` | Stops the agent's turn | No |
| `user.interrupt` naming the primary thread | Stops the agent's turn | No |
| `user.interrupt` naming one of a run's threads | Stops nothing | No |
| `user.message` asking the agent to stop its runs | Asks the agent to do the stopping | Not directly; a stopped run ends with `result.type: "stopped"` |
| `user.message` asking the agent to continue its runs | Resumes runs that might be waiting for it after an interrupt | No |
| A result with `is_error` set to `true` for an allowed custom tool call | Cancels that waiting call | No |

**Notes**

- No event from the client ends a run. Stopping always goes through a request to the agent.
- The budget can block both `user.message` rows. While the session is `idle` with `budget_reached`, a `user.message` returns 400, so raise or remove the budget before asking the agent to stop or to continue.
- The error result applies to a run thread's custom tool call that still waits on the client after an interrupt. Put text in `content` that says why the call was cancelled, for example:

```text
Cancelled: the operator interrupted this job before the export ran.
```